# How to synthesize user interviews with Claude Cowork

Claude Academy's user-interview synthesis use case is a design workflow of about 10 minutes. Claude Cowork takes raw interview transcripts and produces a research findings doc made of themed findings and supporting quotes.

**1. Gather the study files.** Drag the raw transcripts, the discussion guide and the participant roster into a single folder on your machine. A folder named Research / Onboarding-Study-Q2 might hold `P01-transcript.txt`, `P02-transcript.txt` and `discussion-guide.pdf`.

**2. Give Claude access.** In the Claude desktop app, grant access to that folder so it becomes the working folder. Claude reads its inputs from there and writes the findings doc back to the same place. Because the folder supplies the context, every transcript gets read and nothing depends on memory.

**3. Add an example, if you have one.** Put an example you like into the folder. Claude matches its structure and voice.

**4. Send the prompt.**

```
Synthesize the interview transcripts into a research findings doc. Cluster the observations into 5-7 themes, name each plainly, support each with 2-3 verbatim quotes attributed to participant ID, and end with the open questions the team still needs to answer.
```

**5. Ask for uncertainty flags.** Append "flag anything you're not confident about" to the prompt. The flags tell you where to look first when you review the draft.

**6. Review.** Open the findings doc in the working folder and begin with the flagged items. Then read through the themes, their attributed quotes and the open questions at the end.